`anthropic.Anthropic(api_key="your-api-key")` is the explicit-key form of client construction in the Anthropic Python SDK. The string passed in becomes the key that this Claude API client uses.

```python
import anthropic

client = anthropic.Anthropic(api_key="your-api-key")
```

The form is reserved for cases in which a specific key must be injected. In all other cases the preferred call is `anthropic.Anthropic()` without arguments, which resolves credentials from the environment.